**The input bill for resent reasoning on Claude models**

A multi-turn application gets continuity of reasoning from Claude in one way: it includes the thinking blocks from earlier assistant turns in the next request. Preserved thinking, a Claude Platform feature, then sorts those blocks into ones the model can use and ones it can't. That sorting affects cost, because on models with preserved thinking (Claude Opus 5.5 and Claude Sonnet 5.6 are two examples) a usable block remains in context and counts as billed input.

Two kinds of dropped block are not billed.

- **A block the current model can't use.** After a model switch, the API leaves it out of that request and does not charge for it.
- **A block from another account.** Claude Fable 5.2, Claude Mythos 5.2, Claude Opus 5.6, Claude Sonnet 5.6, Claude Sonnet 5.5 and Claude Haiku 5.5 produce blocks that work only in the account that generated them or in a linked one. Elsewhere the API drops them without charge, and the request goes through. The definition of your account varies by platform.

A third kind of drop comes from the prefix check, which a block fails when `system`, `tools` or an earlier message has changed. For that case, `prefix_mismatch_behavior` picks between a 400 error and having the API drop the failing blocks. Choosing the drop avoids the error, but dropping thinking has a cost of its own.

A team explaining its input usage can look at `input_transformations` in each response, which names the thinking blocks that the API dropped or let through.